**Q: What exactly should my ticket to our claude.ai admin say? I need a replacement connect token for a Claude Enterprise MCP tunnel, and I'd like to avoid back-and-forth.**

Address it to an Owner or Primary Owner, and ask for four things:

1. Open the tunnel's page from **Organization settings > Tunnels** in claude.ai.
2. Create a token under **Connect tokens**. Every token needs a name of its own, so add the date to it.
3. Send the token through our secrets manager. It is shown only once.
4. Leave the old token active, because an install of the tunnel stack disconnects when its token is revoked.

When the token arrives, record its expiry date and switch each install that uses the old one. If the old token leaked, use the leaked-credential response instead.